A newsroom tool has Claude draft long event recaps into a publishing tool, and editors want the text to appear while it is written. The engineer keeps an inventory that maps each Claude feature to its endpoint and data handling status, and this addition needs an entry.

Fine-grained tool streaming is the match. It streams a tool's input to the client without server-side buffering or JSON validation, which brings the first fragment of a long recap sooner. He enables it by setting `eager_input_streaming` to `true` on the publishing tool and streaming the Messages API request.

The endpoint to record is `/v1/messages`, which is where the feature's data handling eligibility applies. There it is eligible for HIPAA readiness, and it is eligible for zero data retention with restrictions that apply to Covered Models.